**Q: I've used `POST /v1/messages` for ages. I figured Claude Managed Agents was just an extra option on that same call. Is it?**

No, it has endpoints of its own. On Claude Platform, the Messages API (`POST /v1/messages`) handles direct model interactions: your code sends messages to Claude. Claude Managed Agents is used through three other APIs, all currently in beta:

- **Agents API** (`POST /v1/agents`) defines reusable, versioned agent configurations.
- **Sessions API** (`POST /v1/sessions`) runs stateful agent sessions in managed cloud sandboxes.
- **Environments API** (`POST /v1/environments`) configures sandbox templates for those sessions.

Stay with Messages when you want to talk to the model directly. Move to the Agents, Sessions and Environments endpoints when you want managed agent infrastructure.